To narrow a dream listing in the Claude API by creation time, supply a lower bound, an upper bound, or both, written as RFC 3339 date-times. The boundary instants themselves are excluded from the results. On List Dreams (`GET /v1/dreams`, beta), the lower bound is the query parameter `created_at[gt]` and the upper bound is `created_at[lt]`; neither is required.